Free, deterministic grading is tempting for any Claude app eval, and where it truly captures what the app's owner cares about, the cheapest option is the one to take. Checking that generated code compiles is such a case. A property that calls for judgment is different: low cost is no reason to force a code-based test onto it. The method to hold back from in that situation is the programmatic check.